You don't have to wait out the 15 minutes when Claude Code skips a plugin's stdio MCP server with `Skipping connection (recent failure cached...)`. Working interactively, open `/mcp`, pick the server and choose **Reconnect**. From an Agent SDK application, pass the server's name to the reconnect method for your language: Python uses `ClaudeSDKClient.reconnect_mcp_server()`, and TypeScript uses `reconnectMcpServer()`.